It is the busiest week of the quarter at an accounting practice, and the IT lead, Hannah, would like to get a head start on moving Claude to the company login. Her worry is locking forty accountants out in the middle of their deadlines.

She can safely do domain verification now. This step of single sign-on (SSO) setup, for Claude Team plans, Enterprise plans and Console organizations, proves that the practice owns its company domain. Once the domain is verified, SSO can be configured for accounts that use it.

Verification on its own does not affect existing users' ability to access Anthropic's products. End users' access changes only once SSO has been set up and explicitly enforced. Hannah verifies the domain this week and leaves SSO setup and enforcement for a quieter time.